**Trace settings and workspace coverage in `anthropic_beta_telemetry_destination`**

The Anthropic Terraform provider, which is in public beta, manages an Anthropic organization and its Claude Managed Agents resources as code. One of its data sources, `anthropic_beta_telemetry_destination`, reads an OpenTelemetry destination. A destination is an OTLP/HTTP endpoint, together with the request headers sent with every delivery, a setting for what the exported spans contain, and the workspaces it covers. Each destination belongs to an organization and is looked up by the required `destination_id` (`tdst_...`).

Two read-only blocks describe what a destination is set to receive. The first, `traces`, holds the destination's settings for the traces it receives, in four attributes: `content_mode` (String), `enabled` (Boolean), `endpoint_url` (String) and `max_content_bytes` (Number).

Of these, `enabled` answers the most basic question, which is whether the destination receives traces at all. A value of false does not erase anything: the destination keeps its other settings. The `content_mode` attribute states what the exported spans contain, and it has two available values, `"metadata_only"` and `"content"`.

The second block, `workspaces`, states which of the organization's workspaces the destination covers. It has three nested attributes, named `all`, `exclude` and `include`. Coverage matters because a workspace's spans go to every enabled destination that covers it, so one workspace can send spans to several destinations.